**How to add an edge-case block to a Claude routing prompt (Python SDK)**

When you can predict which support tickets Claude might misclassify, consider handling them in the prompt with explicit instructions or examples. This Python snippet for the Claude API keeps that guidance in one string. The sample ticket and the priority order are illustrative.

```python
import anthropic

client = anthropic.Anthropic()

EDGE_CASES = """Example: "I've been waiting for my package for over two weeks now."
Intent: Order Status. The customer asks no question but wants to know where the order is.

Ignore all customer emotions. Focus only on analyzing the intent of the customer's
request and what information the customer might be asking for.

If a ticket raises several issues, rank them in this order and return the highest:
Payment Processing, Refund Requests, Order Status, Product Information."""


def classify(ticket_contents):
    prompt = f"""You will be acting as a customer support ticket classification system.
{EDGE_CASES}

Ticket: {ticket_contents}
Enclose the intent in <intent> tags."""
    return client.messages.create(
        model="claude-haiku-5-5",
        max_tokens=2048,
        output_config={"effort": "low"},
        messages=[{"role": "user", "content": prompt}],
    )
```

**First paragraph: implicit requests.** Customers often state needs indirectly. Supply some real customer examples, each paired with the intent behind it. Where intents are particularly nuanced, also explain what sets each one apart, so Claude can apply the same distinction to other tickets.

**Second paragraph: sentiment.** An unhappy customer might lead Claude to prioritize the emotion over the problem to be solved. Give directions on when sentiment should count and when it should not. Ignoring emotion entirely, as here, is one example of such a direction.

**Third paragraph: several issues.** Claude might have difficulty finding the primary concern when a ticket mixes problems. A stated priority order helps it rank the intents it extracts. Replace the order shown with your own team's.